The **Remove** or **Delete** command, applied in claude.ai or the Claude desktop app to a skill that you created or uploaded, deletes that skill. Skills are directories of instructions, scripts, and resources that Claude loads for specific tasks. The deletion reaches other people as well: anyone you shared the skill with loses it. If you may want the skill later, open the menu at the top of the skill's page and select **Download** first, which gives you a copy that you can upload again.